Each session's own `/workspace` volume is what carries files from one sandbox to the next in self-hosted Claude Managed Agents on Kubernetes and Docker Compose. `/workspace` is the working directory where the agent keeps its files. When the session becomes idle, its sandbox stops. The sandbox that comes after it finds the same files in place.